Fallback credit redemption on the Messages API, validation of an `mcp_oauth` vault credential, and a group of other restricted calls share a status code when sent from a `limited` Claude Managed Agents cloud sandbox (beta, header `managed-agents-2026-04-01`). Their wording differs: the first says the credit `cannot be redeemed`, the second says requests `are not allowed to validate a credential.`, and the third says they `are not allowed to use this endpoint.` That last phrase also appears with 403 for creating or updating vaults and vault credentials. For the three cases listed first, the Claude API returns 400.